A customer support lead remembers the team agreeing in chat to change how it describes a product, though no formal document mentions it. Slack is where such things tend to surface: according to the search strategies of Tribe AI's Brand Voice plugin for Claude Cowork, Slack channels contain informal brand discussions, decisions and evolving brand voice patterns. The plugin's discover-brand skill looks for channels such as #brand, #marketing, #brand-voice, #style-guide and #creative, and checks channel topics and descriptions for brand-related content. It also searches messages for "brand guidelines", "brand voice", "tone of voice", "style guide" and "brand update". The strategies add that recent messages may reveal brand changes not yet documented formally.